**Passing a value into a saved Claude Code prompt**

One saved prompt can serve many cases in Claude Code if the part that changes is supplied at run time. Consider a custom slash command, defined by a `.md` file in `.claude/commands`, that merges a Git worktree kept under `.trees`. The worktree name differs on every run, so the file leaves a slot for it:

```text
.trees/$ARGUMENTS
```

Whatever you pass to the command fills that slot, so `develop` yields `.trees/develop`. The token that performs this substitution is `$ARGUMENTS`.